A complex task sometimes goes better when it is divided among several agents that run at the same time, each keeping a context separate from the rest. Splitting work this way helps raise output quality, and it can bring the task to completion sooner. In Claude Managed Agents, the feature that provides this is called multiagent orchestration. It is in beta, and it keeps the whole effort inside one session, where one agent coordinates with the others.